A landscaper has three questions on a Monday morning: which bills fall due by Friday, what she owes her nursery supplier, and what she owes everyone altogether.

The QuickBooks report traps file in Anthropic's Small Business plugin sends these questions to different places. Aging reports must be constrained or they overflow the output limit, so skills narrow the accounts payable detail call, `qbo_accounting_get_ap_aging_detail`, in one of two ways:

- `due_before` limits it to a date window, which answers the Friday question.
- `vendor_name` limits it to one vendor, which answers the nursery question.

The third answer does not come from an aging call. A constrained call returns only a subset of rows, so the whole-book payables total is taken from the A/P (accounts payable) line on the balance sheet, which always covers the whole book.